**What a tool handler hands back in Go**

A car wash chain's texting assistant tells drivers whether rain will undo a wash. Its existing helper accepts a city string and returns a plain sentence, and the developer hopes to plug it into Claude unchanged.

The beta tool runner of the Anthropic Go SDK expects a different signature. The handler passed to `toolrunner.NewBetaToolFromJSONSchema` receives a `context.Context` and the typed input struct, and it returns `(anthropic.BetaToolResultBlockParamContentUnion, error)`. Text goes in the union's `OfText` field as a pointer to `anthropic.BetaTextBlockParam`:

```go
type GetWeatherInput struct {
    City string `json:"city" jsonschema:"required,description=The city name"`
}

handler := func(ctx context.Context, input GetWeatherInput) (anthropic.BetaToolResultBlockParamContentUnion, error) {
    return anthropic.BetaToolResultBlockParamContentUnion{
        OfText: &anthropic.BetaTextBlockParam{
            Text: fmt.Sprintf("The weather in %s is sunny, 72°F", input.City),
        },
    }, nil
}
```

The car wash developer swaps the sample sentence for the old helper's output, passing it `input.City`.